# Troubleshooting: Set Connector Request Block returns 404, 403 or 503

This entry covers `POST /v1/organizations/connector_request_blocks/{directory_connector_id}`, the Claude API endpoint that blocks a directory connector so that members cannot ask for it. The endpoint is part of the beta Connectors API, which is available to Claude Enterprise organizations only. Claude Platform (Claude Console) organizations and organizations with HIPAA readiness enabled do not have it.

**The call returns `404`.** Check the headers first. Without `anthropic-beta: ce-connectors-2026-09-16`, the API answers `404` as though the endpoint did not exist. If the header is present, check the connector. The endpoint blocks only a connector that the connector directory lists and shows to the organization, and any other gets `404`. For a connector that the directory no longer shows, deny its Connector Request with `block`.

**The call returns `503`.** Setting a block happens in steps, and each step takes effect on its own. The call may therefore have stopped part of the way. Members whom it denied remain denied, and no block was recorded. Send the same call again to finish.

**The `503` carries `block_not_recorded`.** Every waiting member was denied, but the block itself was not recorded. Repeat the call. Should the repeat return `404`, the directory may have stopped showing the connector in the meantime, and denying its Connector Request with `block` sets the block instead.

**The call returns `403` with `sandbox_egress_restricted`.** This is the endpoint's other specific error code.

Both codes appear as the value of `error.details.error_code` in the response body. The endpoint can also return the general HTTP errors of the Claude API.